An engineering group prototyped a tool that explains legacy firmware code, using an early-access model that everyone on the team calls "mythos preview". Now the prototype is becoming a supported internal service, and the lead wants to know whether to keep that model.

The prototype's ID, `claude-mythos-preview`, belongs to Claude Mythos Preview, which is deprecated on the Claude API with its retirement date still to be announced. Its successor is Claude Mythos 5.2, model ID `claude-mythos-5-2`, and that is the model to use when someone asks for "mythos preview". The lead swaps the ID in the service's configuration and treats the change as a model migration. One condition applies: Claude Mythos 5.2 is open to verified organizations only, and an organization without verification uses `claude-fable-5-2` (Claude Fable 5.2).